# Timeline of a research turn, finished and interrupted

This sequence follows the research analyst in the Chat SDK × Claude Managed Agents quickstart, found at `managed-agents/chat-sdk` in `anthropics/claude-quickstarts`. A user has opened a new chat and asked for a brief.

**Within seconds.** The acknowledgment appears, and the Send button has been replaced by Stop.

**For one to three minutes.** Searches fill the activity feed, the live view of the agent's tool calls.

**Next.** The brief types itself out. The bridge, the server code between the session and the chat, posts replies with `thread.post()`, which takes standard markdown. On web the markdown passes through and `web/app.tsx` renders it with `react-markdown`; on Slack or WhatsApp the Chat SDK would convert it to the platform's markup. The analyst's system prompt bans headings, tables and code fences. They would not break anything, but the output is a chat bubble, and the analyst is meant to read like a colleague texting, not a report generator.

**At the end.** A collapsed tool-call trace appears with the **Brief ready** card, which carries the turn's stats and a link to the session trace.

## If the user presses Stop during the searches

1. The browser's request is aborted, and that is all. The bridge does not watch the signal, so the Managed Agents turn keeps running server-side.
2. The user sends a follow-up straight away. It queues behind the first turn, so its answer is slow. This is not a hang.
3. The first turn produces its replies. The bridge drops them rather than posting them into the follow-up's request.
4. After the turn finishes, the user picks the chat again from the sidebar. The session's event log kept everything, so the replay includes the replies that went nowhere.